Close to three inches for a 2nd grader and at least an inch and a half for a 10th grader: these are the amounts of room Claude is told to leave for a student's answer on a printable worksheet, with grade deciding the size. The room sits beneath the prompt as bare white space. It gets no fill, no rounded corners and no border, not even a faint one. This definition of an answer space governs the Design pages of the `k12-lesson-differentiation` skill in anthropics/k12-teacher-skills.